**Q: Can I attach an agent hook to any event a prompt hook works on? I was planning to put one on `PermissionRequest`.**

Almost any, but you picked the one exception. In Claude Code, agent hooks (`type: "agent"`, which spawn a subagent with tool access to check a condition) support the same events as prompt-based hooks, except `PermissionRequest`.

A prompt hook wouldn't get you a denial there either, since its `ok: false` answer doesn't deny a permission request. If your goal is to refuse an approval from a hook, write a command hook that returns `hookSpecificOutput.decision.behavior: "deny"`. Agent hooks are also experimental and may change in future releases, so command hooks are the preferred choice for production workflows.